**"Waiting on Anthropic" and "Waiting on your tenant admin" in Claude for Government**

Labels such as **Waiting on Anthropic** or **Waiting on your tenant admin** tell an organization owner in Claude for Government who has to act before a blocked step can clear. The alternative to such a label is a button leading to the page where the problem is fixed. One or the other, along with the reason for the block, is shown by the first unfinished required step on the organization's Readiness page, the admin portal checklist of what members need before using Claude.